**Preserved thinking with async tools**

Preserved thinking is supported with async tools in the Claude Messages API. The feature applies a prefix check, which edits to earlier parts of a request can fail. Running results (sent while a call is still running) and late results (sent later for an earlier call) pass it, because they are new content at the end of the conversation. If the prefix check does fail, the outcome depends on the model.